**Q: I went looking for workspaces in our Claude Enterprise organization and found only chats and projects. Am I missing a setting?**

You're looking in the wrong kind of organization. A Claude Enterprise organization, which is for using Claude apps such as claude.ai, holds members, chats, projects, and files.

Workspaces belong to a Claude Console organization, the kind for building with the Claude API. It holds members, service accounts (identities for programs), Developer API keys, and workspaces. Inside it, the default workspace has files, batches, and limits. Any other workspace has those three as well, plus members of its own.

Both kinds have members and files, but in a Claude Console organization the files sit within a workspace.